Bulk Photo & Video Upload for Etsy, a Claude marketplace plugin, includes five skills. They are add-listing-videos, bulk-upload-photos, find-photo-gaps, main-photo-and-alt-text and photos-for-options. Each skill covers one kind of Etsy listing task and carries a description of the seller requests it is meant for, such as replacing a video or asking for a photo audit.